**The handshake succeeds, but the data comes out wrong**

Marcus built a Model Context Protocol (MCP) client against a Beta extension some months ago. A partner's newer server negotiates the same extension with no complaint, yet his client misreads the fields that come back.

SEP-3392, "Extension Lifecycle" (created 2026-09-25, Final), warns about exactly this symptom. Experimental and Beta extensions may make breaking changes while keeping one identifier. Two implementations built against different revisions of the extension can therefore negotiate it successfully and then misparse each other's data.

A matching identifier is not proof that both sides expect the same data. The required defense is validation: implementations MUST validate extension data, as SEP-2133 requires. Marcus adds checks on incoming extension data before his client acts on it. If the extension has a `revision` setting, his client can also refuse a revision that it does not know.